Sales keeps forwarding one question to the engineer behind a fleet-maintenance product: "Can it run through the cloud account we already have?" One prospect uses Microsoft, another Google, a third AWS. The product was tuned on Claude Sonnet 5.5, and she would like to keep that model for all of them.

All three vendors are covered, because Claude Sonnet 5.5 is offered on seven platforms:

- Claude API
- Amazon Bedrock
- Amazon Bedrock (bedrock-runtime)
- Claude Platform on AWS
- Claude Models on Google Cloud (Google managed)
- Claude Models on Google Cloud (Anthropic managed)
- Microsoft Foundry

She should add one caveat for prospects. The model's lifecycle status is Active (legacy): it can still be used, but Claude Sonnet 5.6 is now the current Sonnet model.